A platform team maintains an internal gateway that forwards Claude's replies to other services. The gateway has its own code for reading response bodies, so the team considered bypassing the Anthropic TypeScript SDK with direct `fetch()` calls.

The SDK already covers this need. Most of its methods return a promise called an `APIPromise`. Calling `.asResponse()` on it gives the raw `Response` from `fetch()`, and it returns as soon as the headers of a successful response arrive. It doesn't read the body, which leaves the gateway free to apply custom parsing or streaming logic.

```typescript
const response = await client.messages
  .create({
    max_tokens: 1024,
    messages: [{ role: "user", content: "Hello, Claude" }],
    model: "claude-opus-5-6"
  })
  .asResponse();
console.log(response.headers.get("X-My-Header"));
console.log(response.statusText);
```

An error status makes `.asResponse()` throw an `APIError`. When parsed data is wanted alongside the raw `Response`, `.withResponse()` is the method to call.